**`/openid/v1/jwks` and stale inline keys**

`/openid/v1/jwks` is the path that returns a Kubernetes cluster's JWKS, the key set Anthropic uses to validate signatures on the cluster's service account tokens under Workload Identity Federation (WIF). A mismatch in these keys is the most common Kubernetes-side cause of a failed token exchange for the Claude API. For a federation issuer whose keys were pasted in `inline` mode, fetch them again:

```bash
kubectl get --raw /openid/v1/jwks
```

Then update the issuer with the contents of the returned `keys` array, leaving off the surrounding `{"keys": [...]}` wrapper.